**Q: I set `"suppressOutput": true` in my Claude Code hook's JSON to hide its output, and nothing changed. Did I put it in the wrong place?**

Placement isn't the problem. `suppressOutput` has no effect in Claude Code hook JSON output. It's one of the universal fields, alongside `continue`, `stopReason`, `systemMessage`, and `terminalSequence`, so every event accepts it, and its default is `false`. Setting it to `true` doesn't change what Claude Code does, so you can remove it from your hook without altering its behavior.

The other universal fields do have effects on events that honor them. For instance, `systemMessage` shows the user a warning, and `continue: false` ends Claude's turn after the hook runs.